Research that keeps Claude searching for a long time can be split across requests by the Messages API. The application receives an assistant message that is not yet final and resumes by sending that message back in a new request, with no edits. With the beta Resumable Messages feature enabled, the resumption token is used to continue. Code that drives the web search tool should check `stop_reason` for the value that signals this state, `pause_turn`.

```json
{"stop_reason": "pause_turn"}
```